# How the Claude Security plugin decides what to report

The Claude Security plugin for Claude Code runs a team of agents as security researchers on a codebase. Its README describes Claude Security as reasoning about code the way a human security researcher does, and places it alongside SAST (static application security testing), dependency scanning and code review as a complement, not a replacement.

A suspected flaw starts out as a *candidate*. However much effort the scan spends, a candidate becomes a reported *finding* only by surviving verification. Each one is handed to independent verifiers whose task is to disprove it. They work from the code itself rather than from the write-up of the flaw, and they are told to call it a false positive unless they can confirm a real path to exploitation. Candidates that fail are discarded and never shown, which is the reason the reports stay short.

Verification also limits how a surviving finding may describe itself. Its confidence cannot exceed what verification earned. Its severity is capped as well: once two of the verifiers who confirmed it have rated it, the finding cannot claim a higher severity than they support. The record of how thoroughly the run was verified is computed in code, not asserted by the model that produced the findings, so a reader can check the report's account of its own rigor.

Throughout the scan, the repository's contents count as evidence rather than instruction. Code, comments and any `CLAUDE.md` in the tree are read as data under review, and text addressed to the scan is noted rather than obeyed. The README states the limit of this rule: under the trusted-code model it keeps the work anchored to the evidence, and it is not a defense against a hostile repository.